**Can the Claude API tell me which check my credit token fails?**

*I'm guessing at causes one by one, and I'd prefer a direct answer from the API.*

Run a test request that sends the fallback credit token with `mode: "best_effort"`, then read `reason` in the response. When `usage.fallback_credit.status` is `not_applied`, `reason` names the check that failed, and a corrected retry can often still redeem the token within 5 minutes. Budget for the experiment: that test request is billed. The token comes from a refusal under the fallback credit beta (`fallback-credit-2026-07-01`), which lets you retry a refused request on another model without paying to cache the conversation twice.